Developers on Claude Platform on AWS get an end customer's Verification Portal enrollment link from a different endpoint than `action_urls`. They send no request body, put the user profile ID in the path and add a beta header. Back come `url` (the link) and `expires_at` (when it stops working), matching the fields `action_urls` returns. The endpoint is `enrollment_url`:

```
POST /v1/user_profiles/{id}/enrollment_url
anthropic-beta: user-profiles-2026-08-18
```